**Q: Half our team works in Claude Desktop's Code tab. Does their usage count toward the group totals that our Claude apps gateway logs, or is there extra setup?**

There's extra setup. First meet the gateway's conditions for applying `code` settings in the Code tab. Then put a setting, such as `attributionProject` (the key naming the group that spend is logged under), beneath a gateway policy's `code` key. In that same edit, rename every `cli` block to `code` so the gateway can start. Coverage can still be incomplete: spend from Cowork, Chat, and other Code tab sessions can be missing from the total. Logging by group itself needs `billing_group_tag` in the `admin:` block of `gateway.yaml` and Claude Code v2.1.327 or later on gateway replicas and developers' machines.